openpyxl counts cell indices from 1, so row=1, column=1 refers to cell A1. The xlsx skill in the excel-demo of anthropics/claude-agent-sdk-demos states this among its best practices for the library. The same list covers large files, for which the skill recommends two options: `read_only=True` when reading and `write_only=True` when writing.